The head of a three-person legal team wrote down one line about liability limits when recording the team's negotiating positions. He now asks whether one line is enough for reviewing subscription contracts.

The saas-msa-review skill, from the commercial-legal plugin in Anthropic's claude-for-legal repository, expects the team's practice profile (the file holding its playbook) to carry four separate liability positions. One is the direct cap, as a multiple of fees. Another is indirect damages, which may be excluded, capped or uncapped. The third is the carveout list, naming what is acceptable above the cap. The fourth is the cap base, meaning which definition of fees the team will accept. If the playbook has only one "standard position" field, Claude is told to note: "Your playbook has a single cap position — consider splitting into direct/indirect/carveouts/base for more precise review."